**I uploaded a huge 4000×3000 chart to claude-fable-5 so the tiny labels would be readable. Does the model actually get all those pixels?**

It doesn't. The Claude API automatically scales down any image that exceeds the model's edge limit or visual-token limit before Claude sees it, and small details shrink along with everything else. A visual token is one 28×28-pixel patch of the image.

claude-fable-5 is a high-resolution-tier model, with limits of 2576 pixels per side and 4784 visual tokens, so a 4000-pixel-wide chart is reduced. Standard-tier models stop at 1568 pixels and 1568 visual tokens.

When a label is too small at the resolution Claude sees, prompting cannot recover it. The Claude Cookbook's zoom tool addresses this: it crops the region Claude asks for from your full-resolution original and returns it magnified.